"Connectors: put Claude to work in the tools you use every day," the webinar Anthropic and Andela scheduled for December 18, 2026, included a segment on why context matters. The plan was to show one request answered twice, once with access to the user's work and once without it, and to explain why the difference between the two answers changes what the user can trust. Connectors link Claude to a person's email, calendar, files and chat.